A member who belonged to an RBAC group for only part of a UTC day still matches that group's skill usage filter for the day. This time-of-usage attribution applies to every day a request covers. The group is identified by a bare UUID or by its tagged `rbac_group_...` id, which responses and the spend-limits API both emit. Either form goes in `filter[]=rbac_group_id:{id}` on `GET /v1/organizations/analytics/skills`, the beta Claude API endpoint that Claude Enterprise organizations call with a `read:analytics` key.